**Renaming a telemetry destination without recreating it**

Terraform will plan to destroy a telemetry destination and build a new one if its type is changed from the beta form with no `moved` block. Keeping the existing destination takes three edits: the new type name in the block and everything that references it, `betas` deleted, and a `moved` block linking the old address to the new (Terraform 1.8 or later). `anthropic_beta_telemetry_destination` remains usable. The target type is `anthropic_telemetry_destination`, introduced with its data sources in Anthropic Terraform provider 0.3.0 (2026-12-16).